Grant-rfp-writer, a skill in Anthropic's small-business plugin, names three reliable failures that come from copying text out of the last proposal: the wrong agency name survives, an outdated number survives, and the requirement the text answered last time is not the one being asked now. Any of them reads as carelessness to an evaluator. The skill still advises reusing aggressively, on the condition that every reused paragraph is read against the current requirement and the current recipient before it stays.